**Telling apart 400 errors from Delete Skill**

*So I tried deleting a Skill with the Claude API and got a 400 back. The status alone doesn't tell me much. Is there a more specific code somewhere, and which ones should I handle?*

Look in the response body at `error.details.error_code`. The Claude API's Delete Skill endpoint (`DELETE /v1/skills/{skill_id}`) lists two codes that can appear there:

- `claude_code_key_creator_not_member`, with HTTP status 400
- `organization_on_hold`, with HTTP status 400

Both share the same status, so the status line can't separate them and your handler needs to branch on the value of `error.details.error_code`. These two aren't the only possible failures. Delete Skill, like any method of the Claude API, can also return the general HTTP errors, so keep a fallback case for those.